A failed request can still leave an access record. For the Security posture endpoint of the Compliance API, `GET /v1/compliance/organizations/{organization_id}/security_posture`, the deciding conditions are clearing the key check, the scope check, and the version check, and sending no query parameter. A request that meets them, made with a parent organization key or a single-organization key on Claude Enterprise, records `compliance_api_accessed` on failure just as it does on success.